Two department heads at an airline disagree. One wants developers building on an API, the other wants a finished product for office staff, and their chief technology officer assumes that she must pick a single winner.

Anthropic's page for the webinar "Enterprise Transformation with Claude on AWS: Paths to Production" says that most enterprises end up running more than one path to Claude on AWS. The paths are Claude Platform on AWS, Claude on Amazon Bedrock, Claude Enterprise in AWS Marketplace, and Claude Desktop on Amazon Bedrock.

The on-demand webinar covers which path fits which workload and why most enterprises use several. It also shows what Claude Code looks like live on each path, and how real customers chose, what they were solving, and what shipped. She can watch it to match each department's work to a path.